At a craft brewery, a developer automates keg labels through the Claude API. Her packaged workflow includes a script whose first step downloads and installs a barcode library, a habit carried over from local work. On the API, that step never succeeds.

Agent Skills, the packages of instructions and scripts that Claude uses when relevant, have a fixed set of dependencies on the Claude API. New packages cannot be installed during execution. Only the pre-installed, pre-configured packages are available, and Skills there have no network access either.

The list of available packages is in the code execution tool documentation, since Skills on the Messages API run in that tool's container. She removes the install step, compares every library that the script imports against the list, and rewrites whatever depends on a package that is missing from it.